**I added a branch for `max_workflow_runs_error` under `result.error.type` in my `status_ended` handler, and it never fires. Why?**

It is in the wrong handler. In Claude Managed Agents (beta), `max_workflow_runs_error` appears only on the `workflow_run.error` event, never in the `result` of `workflow_run.status_ended`.

The error comes from the limit on open dynamic workflow runs, which is 10 by default. When a start is attempted at that limit, the server refuses it and sends `workflow_run.error` with `error.type` set to `max_workflow_runs_error`. Because no run was created, `workflow_run_id` on that event is `null`. Move the branch to your `workflow_run.error` handler, and make sure it doesn't try to look up a run by id.